**How `CommandHandler` obtains its channel**

`CommandHandler`, the helper class in the Zoom plugin's Windows Video SDK example (Anthropic's knowledge-work-plugins repository), fetches its `IZoomVideoSDKCmdChannel*` lazily. The first time it sends, it calls `m_sdk->getCmdChannel()` on its `IZoomVideoSDK` pointer. If the channel is still null afterwards, the send method returns false. `SendToUser` has one more guard and returns false when the target user is null.

```cpp
if (!user) return false;

if (!m_cmdChannel) {
    m_cmdChannel = m_sdk->getCmdChannel();
}

if (!m_cmdChannel) {
    return false;
}
```